While debugging a build-automation agent, a developer wants every request to carry the complete conversation so that each logged request can be read alone. The logs show later requests holding only the newest messages. The cause is that the SDK's beta tool runner uses a message thread by default. Message threads are a Claude API beta (header `message-threads-2026-08-12`) that keeps the conversation on the server for a short time.

The default is turned off when the runner is created:

- Python: `tool_runner(..., thread=False)`
- TypeScript: `toolRunner({ ..., thread: false })`
- C#: `ToolRunner(parameters, tools, thread: false)`
- Go: `BetaToolRunnerParams{DisableThread: true}`
- Java: `ToolRunnerCreateParams.builder().thread(false)`
- PHP: `toolRunner(..., thread: false)`
- Ruby: `tool_runner(..., thread: false)`

Go is the one SDK where the flag is set to `true`, since it is named `DisableThread`.